**Q: I'm benchmarking Claude Fable 5.2 against Claude Opus 5.6 with default settings on both. A teammate says that isn't apples to apples. Is she right?**

She has a point, because the effort parameter, which steers how much a model thinks under adaptive thinking, starts from different values. On the Claude API its default is `high` for Claude Fable 5.2 and Claude Mythos 5.2, and `medium` for Claude Opus 5.6, Claude Sonnet 5.6 and Claude Haiku 5.5. Left alone, your Fable runs use `high` while your Opus runs use `medium`. Set the same effort on both if you want a matched comparison. Before adding other models to the benchmark, check that they list a default effort value, since a model without one doesn't support the parameter.